Lerato builds an internal tool for a law office, and she wants a contract PDF stored on Anthropic's side with a record she can keep in her database. So far she has only kept the file on her own server.

The Claude API has an endpoint for this, called Upload File: `POST /v1/files`. The request body is `multipart/form-data`, not JSON, so her HTTP client needs to send a form. A successful call returns a `FileMetadata` object that describes the stored file.

```bash
curl https://api.anthropic.com/v1/files \
    -H 'Content-Type: multipart/form-data' \
    -H 'anthropic-version: 2026-10-21' \
    -H "Authorization: Bearer $ANTHROPIC_API_KEY" \
    -F 'file=@/path/to/file'
```

Lerato saves the returned `FileMetadata` values next to her own contract record.